**`agent_id` is optional on hook inputs, so I need an undefined check in my `SubagentStart` handler too, don't I?**

No check is needed for that event. `BaseHookInput`, the type that every hook input in the TypeScript Agent SDK extends, does declare `agent_id` and `agent_type` as optional. `SubagentStartHookInput` redeclares both as required strings, so code working with that type can rely on them. If your callback takes the broad `HookInput` union, narrow it first by testing that `hook_event_name` equals `"SubagentStart"`.

```typescript
function track(input: HookInput) {
  if (input.hook_event_name === "SubagentStart") {
    const id: string = input.agent_id;
    const kind: string = input.agent_type;
    console.log(id, kind);
  }
}
```